# Commands and skills in Anthropic's HR Plugin: a comparison

Anthropic's HR Plugin, published in the `anthropics/knowledge-work-plugins` repository, offers two kinds of capability, and there are six of each. They differ in who starts them.

| | Commands | Skills |
|---|---|---|
| What they are | Explicit workflows | Domain knowledge |
| How they start | The user types a slash command | Claude uses them automatically when relevant |
| Members | `/draft-offer`, `/onboarding`, `/performance-review`, `/policy-lookup`, `/comp-analysis`, `/people-report` | `recruiting-pipeline`, `employee-handbook`, `compensation-benchmarking`, `org-planning`, `people-analytics`, `interview-prep` |

Company policy shows the contrast clearly, because the plugin covers it both ways. A user who wants the explicit workflow invokes `/policy-lookup`, which finds company policies and explains them. Its listed topics are PTO, benefits, expense, travel and remote work.

A user can also skip the command and ask in ordinary language:

```
What's our parental leave policy?
```

That question triggers the `employee-handbook` skill without any slash command. The skill, which answers questions about company policies, benefits and procedures, searches the connected knowledge base to find the answer.

Reporting is an example of work requested by command. Invoking `/people-report` produces a report on headcount, attrition, diversity or org health.

The names themselves signal the category. Every command in the HR Plugin begins with a slash and is typed by the user, while skill names such as `org-planning` carry no slash.